**Connected** and **Connection failed** are the two results of checking a customer-managed encryption key (CMEK) on Claude Platform. After adding an AWS KMS key in the Claude Console, find it in the **Encryption keys** list and click **Verify** beside it. A passing check displays **Connected**. A check that doesn't pass displays **Connection failed**, which is the signal to troubleshoot the CMEK setup.